Felix asked for a review on his pull request with one comment, `@claude review`, and two things responded: the review check appeared, and a workflow run started too. He wants to know why a single comment set off both.

His repository runs two separate tools. One is Code Review, the managed service in which Claude reviews GitHub pull requests. The other is the Claude Code GitHub Action, running in interactive mode with its default trigger phrase, `@claude`. With that setup, commenting `@claude review` starts the Action as well as Code Review.

The overlap occurs when the Action is in interactive mode and keeps the default phrase. To separate the tools, Felix sets the Action's `trigger_phrase` input to a different phrase and replaces each `@claude` in the workflow's `if` condition with that phrase.